The server API key is the default credential for pausing an agent on a self-hosted Claude Managed Agents server, since such a server starts out with no single sign-on. It travels in the `x-api-key` header, for example `x-api-key: $ANTHROPIC_API_KEY`. On a server that does have single sign-on, the key can stand in for a token that you are unable to get. That fallback isn't guaranteed to work, because the server's single sign-on settings can refuse the key.